**New to extended thinking on the Claude API. Should I be picking a token budget for it?**

Not on current models. For Fable / Mythos 5/5.1/5.2, Opus 4.6+ and Sonnet 4.6+, the recommended form of extended thinking is adaptive thinking, which you request with `thinking={"type": "adaptive"}`. It takes the place of a fixed thinking budget, so there is no token number to choose. In the Python SDK:

```python
response = client.messages.create(
    model="claude-opus-5-6",
    max_tokens=16000,
    thinking={"type": "adaptive"},
    messages=[{"role": "user", "content": "What is 27 * 453?"}]
)
```

The fixed-budget style, set through `budget_tokens`, belongs to older models that came before adaptive thinking.